A houseplant-care app asks users to describe yellowing leaves through a long questionnaire, because its developer assumed the model could only read words. The product manager would prefer that people upload a photo, and also wants a drawn pruning diagram sent back.

Claude Fable 5 (`claude-fable-5`) covers the first wish. Its input can be text and images, so a request can carry the plant photo together with a typed question about watering or light, and much of the questionnaire can go.

The second wish is outside its capabilities: the output of Claude Fable 5 is text. It can return a written assessment and step-by-step pruning instructions, but a picture for the reply would have to come from somewhere else in the app.